Two cryptic lines greet the developer of a patent-search agent on Claude Opus 5.5 after running `prefix_diff.py`, a script that compares a pair of Claude API requests and attributes what changed in the history:

```
messages[i] (user) content[j] (tool_result) changed at char N
content[j] (tool_use) changed
```

Preserved thinking requires the conversation before a replayed thinking block to be unchanged, and each line names a different break. The first corresponds to `tool_results_rewritten`; the code to look for is truncation of tool results applied to earlier turns, such as a function that shortens old patent abstracts. The second corresponds to `tool_use_rewritten`; the usual leads are input normalizers or a `to_dict` call on tool calls.

For the first, limit output before its first send. For the second, return `tool_use.input` exactly as Claude produced it and normalize only a copy used for execution.